**Cleaning history before the next turn: drop thinking blocks that have no summary?**

*No error, no cutoff, `display: "summarized"`, yet one block came back with blank text. I assumed a clean finish always included a summary, so it looks like junk.*

Keep it. A Claude API response can end normally and still lack a summary, so every app should be ready for `thinking` to be an empty string. The part that matters for later requests is `signature`, which holds the full thinking in encrypted form, and a block that has one is valid.

Send such a block back as you would any other, by adding the response's `content` to `messages` unchanged as one assistant message. When you return tool results, every thinking block of the turn in progress is required, and dropping part of a run of blocks produces a 400 error.